Active status doesn't prove that a scheduled deployment in self-hosted Claude Managed Agents is healthy. A scheduled deployment can remain active while its runs report an error. The schedule continues in that state, but each run fails until you fix the error. For that reason, open the deployment's runs first whenever sessions stop starting, and correct whatever they report.